Before running a sale, a Black Friday promotion or a coupon, an Etsy seller can check how the discount affects profit once Etsy fees and costs are taken out. The check can cover a single listing or many listings. In the Claude marketplace plugin Sale & Profit Check for Etsy, the skill that does this job is check-sale-profit.